Cyber Verification Program access levels are set separately for each linked AWS account or Google Cloud project, meaning one that your organization has proved to Anthropic it administers. The program gives approved organizations that use Claude more access. Once approved, open the program's page in the Verification Portal and turn the levels on under **Access on linked accounts**. The portal can ask for billing details first, and a change can take some time to reach the account.